**What's actually new in the Haiku-specific advisor prompt?**

*I already use Anthropic's standard timing and advice blocks with the advisor tool. What would the Haiku version change?*

Most of it will look familiar. For the beta advisor tool on the Claude API, where an executor consults a stronger advisor model, the alternative prompt for Claude Haiku 4.5 coding workloads folds the standard guidance into a single block: consult before substantive work, when stuck, when changing approach and at completion, and take the advice seriously.

Two paragraphs are added at the end. One tells the executor to call the advisor for design, architecture and risk questions even when no file will be touched. The other is a "Hard rule" checkpoint requiring a consult before the first `write_file`, `edit_file` or state-changing bash call.